# Design note: what a compaction summary for Claude should carry

After context compaction, a summary is all that remains of the earlier conversation, so the prompt that requests it determines what later Claude API calls can see. This note covers prompts for a manual chat loop and for the Anthropic Python SDK's `tool_runner` (0.74.1 or later), drawing on Claude Cookbook examples from November 2025.

**Starting structure.** The chat example's `SUMMARY_PROMPT` asks for a continuation summary in five sections:

- Task Overview: the core request, success criteria and constraints
- Current State: finished work, files touched and outputs produced
- Important Discoveries: constraints, decisions, errors and failed approaches
- Next Steps: remaining actions, blockers and priority order
- Context to Preserve: preferences, domain details and promises made to the user

It asks for a result wrapped in `<summary></summary>` tags that is concise but complete, allows immediate resumption, and leans toward including anything that prevents duplicate work or repeated mistakes.

**Accepted losses.** No prompt makes a summary lossless. In the support-ticket example, IDs, categories, priorities, teams, outcomes and progress status survived. The full text of knowledge base articles, the complete drafted responses and the detailed reasoning behind classifications did not. That was usually acceptable, because completion records were what the remaining work needed.

**Decisions for production.**

1. Adapt the prompt to the conversation type, whether brainstorming, technical support or tutoring, and state the domain-specific information that must be kept.
2. Give history-heavy tasks a higher threshold, which means fewer compactions and more raw detail.
3. Design phases so that each depends on a summary of the one before.
4. In a chat interface, display "Summarizing conversation..." or similar while the summary is generated.